A legal team that wants a weekly memo on upcoming product launches, with each entry traceable to the tracker URL it came from, can start from a cookbook Anthropic publishes on GitHub. Besides that cited memo, the cookbook includes a working deploy manifest, a pipeline split into security tiers so that only one worker touches untrusted ticket content, and a route for handing a launch to the full `launch-review` skill. These four items are what the README lists under "You get" for the Launch Radar managed-agent template in the claude-for-legal repository.